A Claude plugin, the set of files that teaches Claude a specific job, does not reach teammates automatically after someone builds it. The author has four ways to share it. It can be passed along as a `.plugin` file, hosted on GitHub so that teammates get updates, or provisioned across the organization by an admin. On Team and Enterprise plans there is also the Share option, which gives the plugin to specific people.